Traffic that gets as far as an MCP server behind an MCP tunnel in Claude Enterprise could use that server's tools without authorization unless the server demands sign-in. For that reason, every such server should require OAuth, following the MCP authorization specification. Enabling it on the server may not be the only step: the organization might additionally have to set up OAuth sign-in through the tunnel, so that need is worth checking.